A person who asks Claude Opus 4.6 about news from December 2025 may get an answer that lacks accurate information. The event falls after August 2025, the last month covered by that model's training data. The same caution holds for every Claude model when a question concerns events later than the end of its training data, a date that Anthropic calls the model's knowledge cutoff.